Seeing a cumulative diff against the baseline in a `/claude-api build-eval` report depends on file snapshots stored with each non-baseline variant of the Claude app. The report builder needs two copies of every edited file in the variant directory, a before version and an after version. They follow the naming pattern `<name>.before.<ext>` for the former and `<name>.<ext>` for the latter, and omitting them removes the vs-baseline diff.